`anthropic.ToolInputSchemaParam` describes the input of a Claude tool in the Anthropic Go SDK, through its `Properties` and `Required` fields. Both can be filled from a Go struct carrying `json` and `jsonschema_description` tags, using the `github.com/invopop/jsonschema` package to reflect the struct into a schema:

```go
func GenerateSchema[T any]() anthropic.ToolInputSchemaParam {
	reflector := jsonschema.Reflector{
		AllowAdditionalProperties: false,
		DoNotReference:            true,
	}
	var v T
	schema := reflector.Reflect(v)
	return anthropic.ToolInputSchemaParam{
		Properties: schema.Properties,
		Required:   schema.Required,
	}
}
```